The executive-briefing skill is a skill file stored at `research-agent/.claude/skills/executive-briefing/SKILL.md` in Anthropic's GitHub repository anthropics/claude-agent-sdk-demos. It belongs to the repository's multi-agent research system, and its job is to transform research findings into executive-ready briefings. Its frontmatter gives the name and the description:

```yaml
name: executive-briefing
description: "Transforms research findings into executive-ready briefings. Automatically activated when user mentions 'executive', 'briefing', 'C-suite', 'board', 'leadership', or 'presentation'."
```

According to that description, activation is automatic when a user mentions any of those six terms.